Files outside the current working directory cannot be modified by a sandboxed command in Claude Code, while that directory itself is open for both reading and writing. A user who needs a different boundary can configure the sandbox to permit or deny particular file paths. Anthropic's October 2025 name for this part of Claude Code's sandboxed bash tool is filesystem isolation.